**Three different outcomes from one Claude API 403 error**

A service account that ends up archived while some of its API keys are not, a user who remains a member after a removal attempt but may have been signed out and may have some API keys turned off, and an API key update that left the key unchanged can all follow from a single error in the Claude API's Organization endpoints. In each case the API could not confirm that the request came from the caller's organization and refused an API key change. The error is `api_key_requester_unconfirmed`, with HTTP status 403.